A gateway routing alias can disappear from the model picker of Claude Desktop on third-party (3P) even though nobody blocked the alias by name. This happens when the alias's `inferenceModels` entry declares the Claude model behind it through `behavesAs`, and that Claude model has been turned off. For example, `{"name": "acme-claude-sonnet", "behavesAs": "claude-sonnet-5"}` goes off together with Claude Sonnet 5. The setting responsible is `deniedModels` (version 20.10192.0 or later), whose entries extend to every ID mapped to a denied model.